**Q: Mechanically, how does Warp's triage improver collect the feedback it learns from?**

A: The improver skill for Warp's issue triage agent, the outer skill that proposes edits to the triage instructions, runs in Oz, Warp's agent orchestration platform. It is set up there as a scheduled "update triage" agent. In Warp's demonstration, the agent first authenticated to GitHub. It then ran a Python script bundled with the skill to pull recent issues carrying feedback, summarized those issues into a JSON file, and read that file back into context. Bundling the script is itself treated as a best practice, since skills can reference resource files instead of writing fresh code on every run.